Anthropic Sandbox Runtime (srt) is a tool that enforces filesystem and network restrictions on processes at the OS level without a container. On Linux it adds a further layer of security with seccomp BPF (Berkeley Packet Filter), a filter that acts on system calls. The filter intercepts the `socket()` syscall, and when sandboxed code asks for an `AF_UNIX` socket, the call returns `EPERM`. Unless Unix sockets have been explicitly allowed, a sandboxed process therefore cannot create new Unix domain sockets for local inter-process communication (IPC).